# Worked example: one call to `transfer_labels`

The label transfer reference in the scvi-tools skill (bio-research plugin, Anthropic's knowledge-work-plugins repository) packages its complete scANVI pipeline as a function that moves cell type labels from annotated reference data to unannotated query data. Its signature is `transfer_labels(adata_ref, adata_query, cell_type_key="cell_type", batch_key=None, n_top_genes=3000, confidence_threshold=0.5)`, and it is used like this:

```python
adata_annotated, ref_model, query_model = transfer_labels(
    adata_ref,
    adata_query,
    cell_type_key="cell_type"
)
```

The call hands back three objects: the annotated query AnnData, the reference scANVI model and the query scANVI model. Inside, the work runs in this order.

First comes reference preparation. `X` is copied into `layers["counts"]`, `sc.pp.highly_variable_genes` selects highly variable genes with `flavor="seurat_v3"` and `layer="counts"` (3000 genes in this call), and the reference is cut down to those genes.

Next, two reference models are trained, scVI and then scANVI built from it:

```python
scvi_ref = scvi.model.SCVI(adata_ref, n_latent=30)
scvi_ref.train(max_epochs=200)

scanvi_ref = scvi.model.SCANVI.from_scvi_model(
    scvi_ref,
    labels_key=cell_type_key,
    unlabeled_category="Unknown"
)
scanvi_ref.train(max_epochs=50)
```

The query is then restricted to the reference's `var_names`, receives a `counts` layer of its own, and is mapped:

```python
scvi.model.SCANVI.prepare_query_anndata(adata_query, scanvi_ref)
scanvi_query = scvi.model.SCANVI.load_query_data(adata_query, scanvi_ref)
scanvi_query.train(max_epochs=100, plan_kwargs={"weight_decay": 0.0})
```

Last, results are written to the query object:

```python
adata_query.obs["predicted_cell_type"] = scanvi_query.predict()
soft = scanvi_query.predict(soft=True)
adata_query.obs["prediction_score"] = soft.max(axis=1)
adata_query.obs["confident_prediction"] = adata_query.obs["prediction_score"] >= confidence_threshold
adata_query.obsm["X_scANVI"] = scanvi_query.get_latent_representation()
```

Because this call leaves `confidence_threshold` at its default, any cell whose top soft-prediction value is 0.5 or higher is flagged as a confident prediction.